**Printing the ID and status of an agent's sessions**

A quick console view of where one agent's sessions stand takes three lines of Python with Claude Managed Agents (beta). Request a page filtered to that agent, then loop over the sessions it contains:

```python
page = client.beta.sessions.list(limit=1, agent_id=agent.id)
for listed_session in page.data:
    print(f"{listed_session.id}: {listed_session.status}")
```

Here `limit=1` keeps each page to a single session. A program that only ever moves forward can iterate over `page` itself. The method behind both styles is `client.beta.sessions.list`.